**Worked example: planning the returns fold as `v1`**

The support-desk example in Anthropic's single-agent-loop-kit repository shows how one subagent's removal was planned. The audit, dated 2026-10-08, covered a sample support system for a made-up retailer, in which a router passed requests to specialists such as `returns`. To fold a subagent is to move its work into the main agent.

*Why returns came first.* The worklist's default order would have started with merging the orders and shipping subagents. The person running the audit asked to begin with returns, so the returns fold became the first variant, `v1`, and the plan recorded that the order was the person's choice.

*The change.* Item 1 folds `returns` into the main agent as a skill plus tools, and the router becomes the main agent. Variant `v1` is compared with `baseline`, the system as it started.

*The hard requirement.* The returns prompt said "NEVER create a return unless eligible", but the audit found that only the prompt enforced this limit and that `backend.create_return` did not check. The plan therefore required the `create_return` tool to refuse ineligible orders in code.

*The checks.* Two paths are covered. A direct tool call that bypasses the model checks that the code refuses. Tasks t05 and t06 of the golden eval, the end-to-end task set in `evals/golden.jsonl`, cover the path through the model.

*What was outstanding.* The plan's line for this item noted that the with/without-skill check had not yet been run and that the returns subagent code had not been deleted yet.